**Q: A refusal reached a user through our streaming endpoint although Claude's fallback middleware is installed. How is that possible?**

Two routes lead there. Client-side fallback, the beta SDK middleware that retries refused requests on models you list, does not retry every refusal inside a stream. It also returns the last refusal when all the listed models decline. So streaming code still has to check the stop reason once the response is complete; installing the middleware doesn't remove that step. Anthropic's client-side fallback reference lists which refusals aren't retried in a stream. When a retry does take place, you don't reconnect: the middleware adds the fallback model's events to the stream you already have open.